**Can my Claude API federation rule match on `audience` only? It seems like the simplest setup.**

It can't. The `BetaFederationRuleMatch` object, which decides whether an incoming JWT (JSON Web Token) qualifies for a Claude API federation rule, must include at least one of `subject_prefix`, `claims`, or `condition`, and `audience` alone is not sufficient. Two other values also fail to meet that requirement. A `subject_prefix` that is wildcard-only, such as `*`, does not count. Nor does an `iss` entry in `claims` that equals the issuer's own `issuer_url`, because that entry narrows nothing. To satisfy the requirement, populate a `subject_prefix` that isn't wildcard-only, a `condition`, or `claims` that go beyond that `iss` entry.